To limit TRES Finance sub-transactions to outflows, pass `-1`; for inflows, pass `1`. The argument that takes this direction value is `balanceFactor: Float`. Narrowing to a wallet requires an array, even for a single id, in `belongsTo_In: [ID]`. An asset is chosen by its key, such as `["ethereum_native"]`, through `asset_In: [ID]`, while a whole asset class uses `asset_AssetClass_In: [ID]`. All four are filters on the GraphQL `subTransaction` query, documented in the tres-rollup-rules skill of the TRES Finance plugin for Claude Code.